Finding a peer you would replace, or an assumption you would set another way, is an expected part of reviewing a comps spreadsheet from Claude. Follow two or three of the multiples back to their fundamentals, compare Claude's reasoning for the peer set with your own choices, and flag any number that fails to tie out so Claude can revise it. The review resembles checking a new analyst's first pass, because the Claude for Financial Services Skills, a waitlisted research preview, produce the draft while the judgment remains with the professional.